Month-end close is an hour away, and a staff accountant has just approved a new way of bundling fee entries. She asks Claude to switch it on immediately and to pause an older one. Both are TRES Finance rollup rules, which consolidate repetitive sub-transactions into one entry per day or month, and neither request can be carried out through the TRES Finance MCP connector.

The tres-rollup-rules skill in the TRES Finance plugin for Claude Code states that activating and deactivating rules is managed by the backend processing pipeline and is not directly controllable via the API. A created rule starts in `PENDING` status and activates on the next processing cycle. What Claude can do is list her rules with the `subTransactionRollupRule` query, whose results include each rule's `status` and `nextActivationDate`, so that she can see where the new rule stands.